`stop_reason` explains why a Claude Managed Agents session went idle, and it is found in the session's events. The webhook payload does not include it, and the session object has no field of that name. After a `session.status_idled` webhook, list the session's events and read `stop_reason` on the latest `session.status_idle` event. A value of `budget_reached` means the session paused at its budget: further `user.message` events return a 400, and only changing or removing the budget resumes the session.